# Which Anthropic Python SDK version does an administration tool need?

An internal tool built on the Admin API, analytics or the usage and cost reports should pin the earliest release of the Anthropic Python SDK that carries everything it calls. These three releases from December 2026 each added part of that surface.

**Choose 2.18.0 (2026-12-07) or later** when the tool:
- reads `plugin_id` in organization skills analytics
- lists workspaces with the `user_profile_ids` filter
- handles the `storage_capacity_reached` error code on workspaces, or the typed errors of the eligibility list methods on beta user profiles
- has middleware that inspects `APIRequest.path`

**Choose 2.19.0 (2026-12-09) or later** when the tool:
- works with Connectors, Connector Requests or Connector Request Blocks in the Admin API
- reads or replaces the IP allowlist
- calls the Claude Tag Bundle repositories or plugins endpoints

**Choose 2.20.0 (2026-12-10) or later** when the tool:
- manages Project tags through the Admin API
- filters or groups the usage and cost reports by claude.ai Project
- filters or groups those reports by Project tag
- reads `delivery_health.traces` on beta telemetry destinations

As an example, a script that replaces the IP allowlist and then breaks down cost by Project tag draws on both 2.19.0 and 2.20.0, so its minimum is 2.20.0. A script that only narrows the workspace list by user profile is satisfied by 2.18.0.